**A colleague told me to use the Group mappings tab in our Claude for Government organization admin portal, but I can't find it anywhere. Is it hidden in a menu?**

It isn't hidden. That tab shows in the navigation only when automatic directory provisioning has been set up for your tenant, so its absence means your tenant administrator hasn't connected a directory. Ask them to set up the SCIM connection.

A related case is when the tab exists but no directory groups have appeared at all. Then the tenant administrator needs to assign groups to the Claude for Government application in your identity provider and run a provisioning sync. After that, you have groups to map to seat tiers and roles.